# Mock interview: embeddings basics for a Claude Platform role

**Interviewer:** Suppose a product manager asks you to add "find similar tickets" to a Claude-powered support tool. Where do you start?

**Candidate:** With text embeddings. An embedding represents a piece of text numerically, and once text is in that form you can measure how close two passages are in meaning. That measure is called semantic similarity. Search, recommendations and anomaly detection are typical tasks built on it.

**Interviewer:** So you would call the Claude API for the vectors?

**Candidate:** No. Anthropic does not offer an embedding model of its own, so the vectors have to come from another company. Anthropic's guidance uses Voyage AI by MongoDB as its example, and it also tells developers to assess a variety of vendors against their specific use case.

**Interviewer:** What does Voyage AI sell?

**Candidate:** Two kinds of product: embedding models and rerankers. On the embedding side there are general-purpose, multimodal, contextualized and domain-specific models.

**Interviewer:** How would you compare it with a competing provider?

**Candidate:** I would look at three factors. The first is the training data, meaning how large the dataset is and how relevant it is to the domain we want to embed. The second is inference performance, which covers embedding lookup speed and end-to-end latency. The third is customization, such as continued training on private data.

**Interviewer:** The ticket tool will be a large-scale production deployment. Does that change your weighting?

**Candidate:** Yes. Inference performance is a particularly important consideration at that scale, so I would measure lookup speed and total latency early in the comparison.